On Team and Enterprise plans, turning off **Life sciences**, or even the whole of Claude Science, does not take away the connectors (Claude's links to outside services) that came with **Claude Science: Life sciences**. Members can still use them afterward. An Owner who wants those connectors gone can remove them in **Organization settings > Connectors**.